**Q: I copied the meeting-creation code from the Zoom plugin's chaining guide, and `/api/meetings` just gives me a 500 saying `missing_host_user_id`. What did I miss?**

The `ZOOM_HOST_USER_ID` environment variable is unset. The Node.js example in the partner-built Zoom plugin (Anthropic's knowledge-work-plugins repository) requires it for server-to-server (S2S) meeting creation, and its `/api/meetings` endpoint returns that 500 error without it. The value fills the host slot in `https://api.zoom.us/v2/users/{hostUserId}/meetings`, where the example POSTs JSON with a Bearer token. The body it sends is:

```js
const body = {
  topic: req.body.topic || 'Auto Meeting',
  type: 2,
  start_time: req.body.start_time,
  duration: req.body.duration || 30,
  timezone: req.body.timezone || 'UTC',
};
```

Here `type` is fixed at 2, `duration` defaults to 30 and `timezone` defaults to `UTC`.